Explicit verification instructions are prompt lines that order a model to check its work, such as "include a final verification step for any non-trivial task" or "use a subagent to verify." Claude Opus 5 already verifies its own work unasked, so these lines cause over-verification and should be removed. Deleting them reduces wasted tokens with no loss in quality. Legacy harness scaffolding, meaning older code around the model that adds separate verification steps, should be removed for the same reason.